"not stored — paste this back next time" is the marking that Claude for Manufacturing's shared reply rules require on a record that could not be saved. A record is a handoff to another skill or a store, such as a supplier bid record. When a skill has no write access in the session, it is told to print the record in full in the reply, laid out as a table and not as a code block, with that marking.